Major releases of the Anthropic Java SDK are tied to Claude API versions. Each request to the Claude API uses an API version, and the SDK's requests use whichever one was current on the release of the installed major version. Adopting a newer API version in a Java application consequently means upgrading to a new major version of the SDK. Release 3.0.0 was the first to use API version `2026-10-21`.